**MCP tunnels on Claude Platform: availability**

MCP tunnels on Claude Platform are a research preview feature. A developer who wants to try them requests access through the form at https://claude.com/form/mcp-tunnels. The preview status covers the deployment described for Claude Platform, including running the tunnel stack on a VM with Docker Compose. Claude Enterprise is handled separately: it has its own guide, titled "MCP tunnels in Claude Enterprise", and Enterprise customers follow that one instead.